**I assumed the "Memory and dreaming for self-learning agents" session at Code w/ Claude 2026 was only about dreaming. Did it cover how to design the memory itself?**

It covered both. According to its listing, the session walked through design considerations for memory architectures, and it also explained how dreaming verifies and enriches memory between sessions. Dreaming was therefore presented with two jobs, checking what is in memory and adding to it, and with a specific timing: the interval between one session and the next. The product in question was Claude Managed Agents, and the talk's overall theme was how memory and dreaming turn those agents into self-learning systems.